An IT manager at a design agency in Lyon is preparing a short briefing before rolling out Claude Enterprise. She read that requests can be sent through Europe, and her draft says, "Our data is kept on European servers."

That sentence mixes up two different things: where traffic is routed and where data is stored. Customer data from Anthropic's commercial products, including Claude Enterprise and the Anthropic API, is stored in the US. Routing is broader. By default, Anthropic may route customer traffic to select countries in Europe, Asia and Australia as well as the US, unless otherwise agreed upon or at the customer's instructions. A request routed to a European country does not change the storage location. Her corrected line reads, "Traffic may be routed to Europe, among other regions, and data is stored in the US."